# Troubleshooting: data missing from a custom collector for Office agents

This entry covers gaps seen after connecting Office agents, Claude's Microsoft Office add-in, to an organization's own OpenTelemetry collector. Several of them are expected behavior.

**No `office_agent.*` metrics arrive.** That is by design. Custom collectors receive no metrics, because this counter namespace routes to Anthropic only. Look in the traces instead: every time a counter increments, a span event is added to the active span, so the same signals can be read there.

**Prompts are present but the assistant's replies are not.** Assistant response text is not part of the emitted span data. Nothing is being stripped from the attributes that are emitted: the collector gets all of them unredacted and unfiltered, including prompt text, tool inputs and outputs, document URLs, and filenames, and your organization owns that data.

**The collector only listens for gRPC.** The add-in runs in an Office WebView, so gRPC isn't supported. Traces are sent by OTLP/HTTP to `{your_url}/v1/traces`, and the collector has to accept them there. Claude Enterprise (OAuth) organizations meet this limit early, since gRPC is rejected at configuration time.

**A direct provider deployment (Amazon Bedrock, Google Vertex AI, or a gateway) sends nothing.** Check `otlp_endpoint`. An unset or empty value means that no custom collector is configured, and the add-in falls back to its default behavior. The value should be the collector's HTTPS base URL; the add-in removes a trailing slash if there is one and then appends `/v1/traces`.

**The collector requires authentication.** In a direct provider deployment, confirm that the optional `otlp_headers` key is written as `key1=value1,key2=value2`, matching the format of the `OTEL_EXPORTER_OTLP_HEADERS` environment variable.